`$ANTHROPIC_VERTEX_PROJECT_ID` is the environment variable that supplies the Google Cloud project ID in the curl request for Claude's beta token counting on Google Cloud (Google managed). The shell expands it into the URL right after `/v1/projects/`. The next segment sets the location, which in this request is `global`:

```bash
https://aiplatform.googleapis.com/v1/projects/$ANTHROPIC_VERTEX_PROJECT_ID/locations/global/publishers/anthropic/models/count-tokens:rawPredict
```

Token counting returns the number of tokens in a Message without creating it.